**Q: Does Devkind's GitHub SEO plugin check for secrets before I publish a repo? What else is included?**

Yes, according to its Claude marketplace listing, GitHub SEO Skill by Devkind includes a pre-publish secret scan. That scan is one of five areas the listing names for this Agent Skill. The other four are a repo audit, a search-ready README, launch order and MCP registry submissions, where MCP stands for Model Context Protocol. In the listing's own words, the plugin is an "Agent Skill for GitHub SEO: repo audit, search-ready README, pre-publish secret scan, launch order and MCP registry submissions."